A publisher keeps its house style rules as curated notes for an editing agent and wants freelancers' tooling unable to alter them. On Claude Platform on AWS, those notes live in a memory store, and blocking every write route under `/v1/memory_stores` means denying four IAM actions:

```text
aws-external-anthropic:CreateMemoryStore
aws-external-anthropic:UpdateMemoryStore
aws-external-anthropic:ArchiveMemoryStore
aws-external-anthropic:DeleteMemoryStore
```

One path remains after those denies. A principal holding `CreateSession`, the action for `POST /v1/sessions`, can attach a memory store to a session with `read_write` access, and `read_write` is the default. The agent in that session is then able to write to the store. The publisher therefore also checks whether the freelancers' role is allowed `aws-external-anthropic:CreateSession`.